# Who to ask when PR Steward won't start

Some reasons that PR Steward in Claude Code doesn't start on a GitHub pull request have to be cleared by someone else. This guide pairs each one with the right person and a request.

**Ask the teammate who opened the pull request**
Their own PR Steward option is **Off**. Request: "Please comment `@claude steward` on your pull request."

**Ask the author to confirm an organization-level block**
Have them open https://claude.ai/settings/claude-code#pr-steward and report any banner. One shows if your organization has turned off PR Steward, and one shows if the GitHub account they connected there is excluded.

**Ask an Owner or Claude Ship admin of your Claude organization**
PR Steward is off for the repository or for the author's GitHub account. Request that they add the repository, or change which authors PR Steward works for.

**Ask an Owner about a bot's login**
On github.com, a bot can be listed in the `steward:` block of `.claude/skills/steward/SKILL.md` and still be filtered out in two ways:

| Setting | Problem | Request |
| :- | :- | :- |
| **Runs for** | It is **Listed users only** and the bot's login is missing | Add the login |
| **Excluded users** | It contains the bot's login | Remove the login |

Comment `@claude steward` once the Owner has made the change.

**Fix the `steward:` block, or ask someone who can edit the file**
If PR Steward can't read the block, the block itself must be corrected. Search other pull requests that bots opened, because PR Steward may have posted its comment about the block on one of those.